A freelance developer, Lucía, is adding a "put it back" button to a website-editing agent that she built for a bakery owner. She wants to know the smallest amount of work needed for that button.

File checkpointing in the Claude Agent SDK fits, because it tracks changes made through the Write, Edit, and NotebookEdit tools and can restore them. Using it takes three steps:

1. Enable it in the options: `enableFileCheckpointing: true` in TypeScript or `enable_file_checkpointing=True` in Python.
2. Capture checkpoint UUIDs from the response stream. A checkpoint is a prompt that starts a turn, and its UUID appears when the `replay-user-messages` extra argument is set.
3. When a restore is needed, call `rewindFiles()` (TypeScript) or `rewind_files()` (Python) with a checkpoint UUID.

Lucía's button triggers the third step with a UUID that she stored in the second.